**Don't let the refresh schedule run on after a lost refresh**

A scheduler that keeps cycling through customers during a server fault can lose one connection after another. Timeouts, `5xx` responses and dropped network connections can each signal a fault at `auth.claude.com`, which refreshes tokens for Linked billing (Claude Platform OAuth, beta). When one of them has forced you to stop refreshing a customer, hold everyone else and try just one customer. New tokens are the only signal to resume. Pick another customer if the trial returns `invalid_grant`, and after any other result leave the remaining refreshes paused.